`cmek_operation_unsupported` is a status `400` Bundle error in the Claude Tag API (beta, Claude Enterprise organizations only). It means the organization uses customer-managed encryption keys (CMEK). Such an organization can't add repositories or plugins through the API, and it can't add or update credentials or domain entries. Ask the Anthropic account team what the organization can change.